**I rambled while dictating to Claude on my iPhone. How do I bail out before it sends?**

Halfway through speaking a prompt my dog started barking, I lost my train of thought, and what I said made no sense. I didn't want Claude to get it. Is there a way to back out?

**Answer:** Tap the "X" icon. When you use dictation (speaking a prompt that gets converted to text) in Claude for iOS or Claude for Android, the arrow icon sends the prompt and the "X" icon cancels without sending it. So when a dictated prompt goes wrong, skip the arrow and tap "X". Dictation starts from the microphone icon on the right side of the chat input field when you want to say the prompt again.